`onPropertyChange` is the `IZoomSDKVideoSource` callback in which the Zoom Meeting SDK for Windows suggests a resolution and frame rate for a virtual camera. The suggestion arrives as a `VideoSourceCapability` with `width`, `height` and `frame` fields. The Zoom plugin's "Send Raw Data" guide advises respecting these values so that the frame rate matches the network, and stores them as targets:

```cpp
void onPropertyChange(IList<VideoSourceCapability>* caps, VideoSourceCapability suggest) override {
    target_width_ = suggest.width;
    target_height_ = suggest.height;
    target_fps_ = suggest.frame;
}
```